An OAuth credential for MCP that is stored in a Claude Managed Agents vault can fail to refresh. To be told when that happens, register an HTTPS endpoint in the Console under Manage -> Webhooks and subscribe it to `vault_credential.refresh_failed`. Anthropic then POSTs a signed event whose `data.type` holds that value, and `data.vault_credential_id` identifies the affected credential, for example so that an on-call engineer can be alerted.